**A manually triggered production deployment in Claude Code**

Shipping an application to production can be written as three steps: run the tests, build, then push to the deployment target. To have Claude Code follow them only when you type the command, and to do so in a separate subagent context, put the steps in a `SKILL.md` with `disable-model-invocation: true` and `context: fork`. The result is a task-content skill named `deploy`, started with `/deploy`.

```yaml
---
name: deploy
description: Deploy the application to production
context: fork
disable-model-invocation: true
---

Deploy the application:
1. Run the test suite
2. Build the application
3. Push to the deployment target
```